Ingrid, a QA engineer, has to confirm that a teammate's Claude assistant can use more than one function for a single request. Her test prompts so far each trigger just one function, so they show nothing about how the functions work together.

She needs a request whose second step depends on the first. The Claude Academy course on Claude with Google Cloud's Vertex AI tests multi-tool use in its Python reminder example with this prompt: "Set a reminder for my doctors appointment. Its 177 days after Jan 1st, 2050." In the course's run, Claude first explained what it needed to do, then called the `add_duration_to_datetime` tool to calculate June 27, 2050, and finally called `set_reminder` with that date. Ingrid can look in the messages list for that order of calls. The course's `set_reminder` only prints a confirmation, which shows the timestamp 2050-06-27T00:00:00.